**My Managed Agents session has a cap on child threads. Will a workflow run that spins up hundreds of agents blow through it?**

It won't, because threads that belong to a workflow run are exempt from the session's child-thread limit. In Claude Managed Agents, dynamic workflows (beta) let an agent write a program that runs many agents, and the server creates session threads for a run of that program as they are needed.

Runs have limits of their own to plan around. A run can have 64 threads working at once, a number the API doesn't guarantee, and a workflow can start 1,000 agents over the run's whole life before the run ends with `thread_limit_error`.